**`product` field in Get Connector Usage rows**

`product` is an optional string-or-null field on the rows returned by Get Connector Usage (`GET /v1/organizations/analytics/connectors`), a beta Claude API analytics endpoint for organizations on a Claude Enterprise plan. It names the product that produced the activity counted in that row. The field appears only when the request grouped by product, as here:

```
GET /v1/organizations/analytics/connectors?group_by[]=product
```

A request without `group_by[]=product` returns rows that carry no `product` field. The call needs an API key with the `read:analytics` scope.